When events indicate that media state has changed, an Android app in a Zoom Video SDK session renders the remote users. The matching flowchart stage, "Handle remote user/media events", sits after local media has started and before the app leaves the session. This event-driven timing is step five of the operational sequence in the Android Lifecycle Workflow, which the Zoom plugin for Claude provides in Anthropic's knowledge-work-plugins repository.